The CI report looks green, but Hannah, a QA engineer, reads the details and finds that every Postgres test for the transcript store was skipped, while the S3 and Redis unit tests ran.

This is expected for the reference `SessionStore` adapters of the Claude Agent SDK for Python. The S3 unit tests use `moto` and the Redis unit tests use `fakeredis`, both of which mock their backends in-process. Postgres has no comparable in-process mock, so the tests for `PostgresSessionStore` are live-only and need a real server. They skip automatically unless the `SESSION_STORE_POSTGRES_URL` environment variable is set. To make them run, Hannah gives the CI job a reachable Postgres server and sets the variable to its connection URL, for example `postgresql://postgres:postgres@localhost:5432/postgres`, before running `tests/test_example_postgres_session_store.py`.